**I thought MCP always required messages on a POST response stream to relate to the client's request. Wasn't that already mandatory in the 2025-11-25 spec?**

It was only recommended. In the 2025-11-25 Model Context Protocol specification, a server responding to a POST request on the Streamable HTTP transport MAY send JSON-RPC requests and notifications before the JSON-RPC response, and those messages SHOULD relate to the originating client request.

SEP-2260 (created 2026-02-16, Final) set out to tighten that language. It pointed out that the specification already described sampling as nested inside other server features, yet the normative requirements did not enforce the constraint. For POST-initiated SSE streams, the proposal changed SHOULD to MUST. Later protocol changes are not reflected in SEP-2260, so use the current MCP specification for today's requirement.